Six hours into a debugging marathon, game developer Felix scrolls up in Claude Code to find a stack trace from the morning. The conversation has been compacted three times since, and on his older install the scrollback reaches only the most recent stretch. He has started pasting important output into a notes file as insurance.

Fullscreen mode in Claude Code 2.1.224 or later handles this. The release of August 7, 2026 improved fullscreen mode so that it kept the full pre-compaction history in scrollback across repeated compactions. Before that version, only the most recent interval was retained.

The improvement was specific to fullscreen mode. If Felix updates and works in fullscreen, the messages from before his first, second, and third compactions all stay available when he scrolls back.